A recruiting startup uses Claude to turn hiring managers' rough notes into job postings, and the team wants to move the feature to a newer model. One founder expects better writing. The other worries that required skills will get dropped. Neither has evidence.

An eval settles this kind of question. It measures whether a Claude app is working by running the app on a set of input examples and grading every output. The typical moment to need one is just before a change: migrating to a new model, rewriting a prompt or adding a tool. Here the team would collect representative notes, agree on how a posting is graded, and compare the grades before and after the migration to learn whether it helped. The `/claude-api build-eval` command guides them through building it, aiming for an eval solid enough to support deploy decisions.